"Subscribing Too Early" is one of the common Windows Zoom Video SDK mistakes listed by the Zoom plugin's video-sdk skill in Anthropic's knowledge-work-plugins repository. It means calling `subscribeWithView` on a user's video canvas from the `onUserJoin` delegate callback, which causes an error because the video is not ready yet. The fix is to move the call into `onUserVideoStatusChanged` and first confirm that the video status reports `isOn`.

```cpp
// WRONG - video not ready
void onUserJoin(...) {
    user->GetVideoCanvas()->subscribeWithView(hwnd, ...);  // Error!
}

// CORRECT - wait for video status
void onUserVideoStatusChanged(...) {
    if (user->GetVideoPipe()->getVideoStatus().isOn) {
        user->GetVideoCanvas()->subscribeWithView(hwnd, ...);
    }
}
```